Switching an agent from `claude-sonnet-5-6` to `claude-opus-5-6` does not change the release stage of the harness that runs it, and neither does moving from the Claude API to Amazon Bedrock, Claude Platform on AWS, or Claude Models on Google Cloud (Anthropic managed). Some features and session behavior on those cloud platforms differ from the Claude API, but the status is the same: Claude Managed Agents is in beta on every model across all four.